**Q: For the MongoDB cookbook on Claude Managed Agents, I figure I have to generate embeddings for the sample transactions myself before starting. True?**

No, the sample data ships with them already computed. The notebook `CMA_with_mongodb_atlas.ipynb` in Anthropic's claude-cookbooks repository grounds a fraud-review agent in MongoDB Atlas retrieval and runs in about 4 minutes. Its input is `seed_transactions.jsonl`, found in the `mongodb_on_cma/` directory under `managed_agents/example_data/`. That file holds 20 sample fraud-review transactions, one per line, with precomputed 1024-dimension embeddings.